**Three ways to add a directory, one level of file access**

The `additionalDirectories` setting, the `--add-dir` flag and the `/add-dir` command all add a directory to a Claude Code session, and all three let Claude read and edit the files in it. They differ in what else comes along. An added directory may contain a CLAUDE.md file of instructions, `.claude/rules/` files and skills (procedures Claude loads on demand), and whether those load is decided by the method used to add it.